Copying the whole agent, editing the copy and deleting it afterward had become routine for the developer of a crossword-clue generator whenever a single puzzle called for another model or one more tool. Claude Managed Agents (beta) makes the copy unnecessary. A session is one instance of an agent inside an environment, and its create request accepts `agent` as an object with `type: "agent_with_overrides"`, which changes parts of the configuration for that session alone. In the Python SDK:

```python
session = client.beta.sessions.create(
    agent={
        "type": "agent_with_overrides",
        "id": agent.id,
        "model": {"id": "claude-sonnet-5-6"},
    },
    environment_id=environment.id,
)
```

The agent resource is not modified and no new agent version is created, so every other puzzle session that references the same agent runs as before. To grant an extra tool this way, the `tools` override must list every tool the session should have.